Legal and Finance each contribute a defined set of answers when a Claude customer applies to Anthropic from a vendor's link for zero data retention or Enterprise Frontier Safeguards (in beta). Legal has the legal name and addresses, the registration country, number and date, and the majority owner with any record of ownership. Finance names at least one publicly available figure with its source: revenue, valuation, funding raised or number of employees. Most answers sit with other teams, so requests should go out early.